A quality engineer suspects that scrap clusters on the night shift and asks Claude to line up downtime records against quality records. In Claude for Manufacturing, this depends on two settings. Source clocks record each data source's timezone and observed skew. When they are not configured, `root-cause-capa` and `daily-production-report` refuse to correlate across sources and report the alignment gap.

The second setting is the shift pattern and day boundary. Without it, `root-cause-capa` cannot run its shift-clustering check, lists it among the checks that could not run, and leaves cross-midnight attribution unresolved rather than guessing which day an event belongs to. `daily-production-report` cannot compute availability in that case, so it reports output only and says why.